**Finding which organization setting changed, and from what to what**

To learn which setting was altered and what its old and new values were, query Anthropic's Compliance API with `GET /v1/compliance/activities` and read each entry of the activity's `updates` array. The setting's name is in the entry's `type`, the new value is normally in `current_value`, and the old value is normally in `previous_value`. Parsing code should tolerate either value being absent or null, because both fields are optional and nullable. The activity that carries this array has the type `claude_organization_settings_updated`.